Two colleagues share a Claude Code mod that draws nothing while Claude is idle. Its drawing test passes on Aiko's laptop and fails on Ben's with `no implementation for ui.render`.

Their Claude Code versions explain the difference. The mod's `ui.render` hook draws nothing by returning `next(e)`, which passes the event on. In a test run with `claude plugin test`, the mount succeeds in that case with no stub, a stub being a function registered with `on` that answers in Claude Code's place. Before Claude Code v2.1.321, however, the mount fails with that error unless a `ui.render` stub is registered. Ben can update to v2.1.321 or later, or register the stub on his older version:

```typescript
on('ui.render', () => ({ type: 'Text', props: {}, children: ['drawn by Claude Code'] }))
```

On v2.1.323 or later, a stub for the band also needs the mod's name as the second argument to `on`, as in `{ plugin: 'my-mod' }`.